**One of our admin API keys has vanished. Is there a record of its removal anywhere?**

Look for an `admin_api_key_deleted` activity in the Compliance API activity feed, which you query with `GET /v1/compliance/activities`. That activity type means an admin API key was deleted, and its `admin_api_key_id` string is the tagged ID of the deleted key, so match it against the ID of the key you are missing.

The record also includes an `actor` field and an optional `created_at` timestamp for when the activity occurred. Passing `admin_api_key_deleted` in the `activity_types[]` query parameter narrows the results to deletions.